# When Claude Desktop deletes its crash reports unsent

An organization that is HIPAA-ready, stores data outside the US, manages its own encryption keys (or is approved to), or has zero or non-default retention for data Anthropic stores gets its essential telemetry reports deleted, not sent. On-device retention periods that the console sets for chats, tasks, and Code sessions aren't such terms. Reports wait locally until a user signs in and Anthropic tells the app which terms apply. One exception exists: a startup failure before the first reading of the terms produces a report that leaves the device. This applies to Claude Desktop 20.3155.0 or later, configured through the Enterprise Admin Console.